At a consulting firm, each claude.ai Project is labeled with a cost code. The billing coordinator keeps a spreadsheet that maps Projects to codes and joins it by hand against token reports.

The Claude API's beta endpoint `GET /v1/organizations/analytics/usage` can group by the tag itself. Besides its 5 dimensions, `group_by[]` takes up to 5 tags, written `tags.claude_project[<key>]` for claude.ai Project tags or `tags.claude_apps[<key>]`. Both kinds share that limit of 5, and neither counts toward the 5 dimensions. With `time_bucket_width` "1h" or "1m", only 1 tag is allowed.

```
GET /v1/organizations/analytics/usage?starting_at=2026-03-01T00:00:00Z&ending_at=2026-03-02T00:00:00Z&group_by[]=model&group_by[]=tags.claude_project[cost_code]
```

Tag grouping can lower the date-range limit and make `ending_at` required, and it returns a 400 for a parent organization's key or where the organization can't use these tags. Calls need a `read:analytics` or Admin API key; HIPAA-readiness organizations get a 400.